The wear item rule in step 9.4 of the fictional Acme Insurance manual (desk_agent eval, Anthropic's claude-cookbooks) depreciates parts that have an Appendix A wear category, using the manual's 3.3 schedule. Part age is counted in whole years from the last replacement in the service history, or from the vehicle's first in-service date if the part was never replaced, to the date of loss. The depreciation percent is the yearly rate multiplied by the age less any years stated after "after year", never below 0% and never above the stated maximum. Only the payable part price is reduced; labor is not.